Trimming a project and freeing space are two ways to unblock a move out of the standalone Claude Design site into Claude, where the project becomes an artifact. Trimming applies when the project holds more than roughly 4000 files or exceeds 1 GB: save a downloaded copy first, take out unnecessary files, then retry. Freeing space applies when you have hit a limit on artifacts in Claude. Removing artifacts you no longer need may help, with no guarantee, and their contents are gone afterward.